The `id` of a `server_tool_use` block, the block recording a call to a tool that Anthropic runs, is what code uses to spot pending work in a Claude API turn mixing server and client tools. Compare each such `id` with the `tool_use_id` values of the result blocks in the same response. No match means the call has not run yet, and the API provides no separate marker for that state. A match means the call is complete and needs nothing from the developer.